**Computer use tool: a prompt for checking each step**

With the computer use tool, which lets Claude operate a desktop through screenshots, mouse and keyboard, supported models such as Claude Opus 5.5 sometimes proceed as if an action succeeded without explicitly checking the result. This prompt prevents that:

```
After each step, take a screenshot and carefully evaluate if you have achieved the right outcome. State in one sentence what the screenshot shows and whether the step succeeded. If it didn't, try again. Only when you confirm a step was executed correctly should you move on to the next one.
```

It ties progress to confirmed outcomes, with a retry after any failure.